**Self-test: five calls in an eval hill-climb**

Each question assumes a Claude-powered app that is improved by changing it and rerunning a fixed eval. The noise floor is the measured score movement that is indistinguishable from chance; here it is about ±3 points.

**1. You skip the analyzer subagent and write a tweak yourself, expecting 1 point. Run it?**
No. An effect under the floor is kept or reverted largely by chance, and the rule covers directly written changes as much as analyzer proposals.

**2. The user names a specific fix that you expect to gain 1 point. Run it?**
Yes. A fix requested by name gets its round. State in the round's status message that you expect it to land inside the noise floor.

**3. The user wants 2-point effects to be measurable. What do you offer?**
More reps (repeat runs per case) or more cases. Those are what bring the floor down.

**4. Three unrelated fixes are ready. May they share one round?**
Normally not, because a round carries one hypothesis about why cases fail. The sole exception is a breadth pass, which combines fixes for gaps that are individually too small to measure.

**5. A paragraph in the system prompt seems to trigger failures in five train transcripts, and nothing shows it helping. Is deletion safe?**
The transcripts cannot settle that. They display what the paragraph makes the model do, and they stay silent about what it prevents or enables without visible action. The proposal to delete it should predict which cases will regress alongside which will recover.